# Three mistaken beliefs about automating a Claude Console organization

**"My API key still invites members, so the January 7, 2027 change missed us."**

It may not have. On that date the default changed: API keys can no longer carry out sensitive actions, such as inviting members, in a Claude Console organization, and an access token is the credential meant for that work. A key that still succeeds may be relying on a setting that lets API keys perform sensitive actions. Anthropic switched that setting on for most organizations whose keys had recently done such things, so that existing scripts would not break.

**"That setting only preserves what our scripts did before."**

The setting reaches further than invitations. With it on, API keys can also manage admins. For that reason an admin should look at it and decide whether it belongs on, even if nobody in the organization chose to enable it.

**"Our directory sync can't touch admins, because those requests always fail."**

They used to fail. Since January 7, 2027, the Admin API can manage admins in most Claude Console organizations. Picture a script that copies membership from another system and sends a removal for anyone missing there, or a role change for anyone whose role differs. When the target was an admin, the request was rejected and nothing happened. The same request can now go through and remove the admin or change the admin's role. Inspect what the script sends for each admin before its next run.